A FHIR search can be told to return only certain fields, or to return a summary view. Choosing fields, such as just `name` and `birthDate`, is the job of the `_elements` modifier. Asking for the summary view is done with `_summary`. Anthropic's Claude for Healthcare plugin documents both in the pagination reference of its `fhir-developer` skill, where the summary and field-selection examples are written as follows:

```
_summary=true
_elements=name,birthDate
```